For tools run by the beta tool runner in Anthropic's SDKs, a returned string is turned into one text content block. Structured data, such as a JSON object or a number, has to be encoded as a string before it is returned.

In Python:

```python
return json.dumps({"temperature": "20°C", "condition": "Sunny"})
```

In TypeScript:

```typescript
return JSON.stringify({ temperature: "20°C", condition: "Sunny" });
```

Numbers are converted with `str(a + b)` in Python and `String(...)` in TypeScript.